An operations engineer drafting a Claude Code plugin has called his slash commands `/run` and `/test` because they were quick to type. A reviewer flags both, and he asks what better names would look like.

The plugin-dev command-development reference in anthropics/claude-plugins-official lists examples on each side, with a reason for every one:

```
Good:
- /mylyn-sync          (plugin-specific prefix)
- /analyze-performance (descriptive action)
- /docker-compose-up   (clear purpose)

Avoid:
- /test               (conflicts with common name)
- /run                (too generic)
- /do-stuff           (not descriptive)
```

His `/test` clashes with a common name, and `/run` is too generic to say what it does. The three good names point to the fixes: add a prefix specific to the plugin as `/mylyn-sync` does, name the action as `/analyze-performance` does, or spell out the purpose as `/docker-compose-up` does.